Two outcomes leave incoming legal correspondence where it was filed in Anthropic's Litigation Counsel Plugin (litigation-legal, in the GitHub repository anthropics/claude-for-legal). If the item is handled and closed and no matter is needed, it is kept in the `inbound/` folder as a record. If the item relates to an existing matter, its file likewise remains in `inbound/`, and the connection is made in `_log.yaml` through the `related_matters` field.